**Worked example: updating a risk assessment with an AI agent**

Anthropic's article "Building AI agents for financial services" illustrates AI agents, meaning autonomous systems that handle long-running tasks with minimal intervention, through a risk assessment that draws on five different systems.

*Without an agent,* the analyst pulls data from each system by hand, reviews it, and then updates the assessment.

*With an agent,* the work runs in this order:

1. The agent monitors transaction patterns across the five systems.
2. It recognizes concerning trends.
3. It drafts updated risk recommendations based on current regulations.
4. It routes the recommendations to the right analyst for approval.
5. The analyst makes the final decision.

The first step depends on reaching the data, and the same article explains why that can be difficult. Core banking systems are typically decades old and were not designed for real-time AI integration. Loan origination systems, trading platforms and compliance databases often use different protocols, data formats and security models. The trouble shows up as core banking platforms from different vendors that are incompatible, departmental data silos that need cross-system orchestration, legacy mainframes that are hard to integrate, and time-sensitive trading decisions that need real-time synchronization.

Anthropic places such projects in a category more complex than typical enterprise deployments. Complex financial contexts, regulatory requirements and direct impact on customer outcomes together create a setting in which, it says, thoroughness trumps speed.